**Q: I've been grabbing `message.content[0]` to get Claude's tool call in Python, figuring it always comes first. Is that safe?**

It isn't, because a text block can come before the tool call in the response content. The Claude Cookbook recipe "Using a calculator tool with Claude" (April 3, 2024) selects the block by its type instead of its position:

```python
tool_use = next(block for block in message.content if block.type == "tool_use")
tool_name = tool_use.name
tool_input = tool_use.input
```

Here `message` is the response from `client.messages.create`. A `tool_use` block is Claude's request to call a tool, and it carries an `id`, a `name` and an `input`. In one of the recipe's examples, the name is `calculator` and the input is `{'expression': '1984135 * 9343116'}`. Keep the `id`, since the tool's result refers back to it.